**Declaring an MCP endpoint for a Claude managed agent**

An agent in Claude Managed Agents reaches an MCP server through its endpoint address, up to 2048 characters long, and toolsets refer to that server by a label of between 1 and 255 characters. In the beta Create Agent call (`POST /v1/agents` with `managed-agents-2026-04-01` in `anthropic-beta`), the address goes in `url`, the label goes in `name`, and `type` is set to `"url"`. An `mcp_toolset` in `tools` must reference the label, or the server is rejected. Together the three fields form one object in `mcp_servers`:

```json
{"type": "url", "name": "inventory", "url": "https://inventory.example.com/mcp"}
```